An engineering manager at a logistics company keeps a wiki page that lists how many sign-offs each part of the repository needs. Nobody checks it before merging, and she also wants to state when Claude is allowed to approve a change.

Claude Approvals reads these decisions from a policy file, `.claude/approvals.yml`. The file tells it who has to approve a pull request and when Claude may approve it. It is a list of rules. Each rule names files under the `paths` key and says what a pull request that changes those files needs, such as how many people have to approve:

```yaml
# .claude/approvals.yml
version: 1
rules:
  - purpose: "API changes take two people."
    paths: ["api/**"]
    verdict: { claude: comments, seats: 2 }
```

She saves the file in the repository's root and merges it into the default branch, which is where Approvals reads it.